**Q: My rule in openshell-policy lists `git` and the traffic clearly goes through, yet the rule shows zero use. What's going on?**

A child process is a probable cause. OpenShell's enforcement lets the children of a listed binary use a rule too, but the audit collector in the openshell-policy reference (anthropics/claude-quickstarts) is stricter: it counts a connection only when the binary is one the rule lists. When a child such as a `git` helper opens the connection, the line is logged under the child's path and the collector drops it. A rule with no `protocol: rest` that is used only this way therefore shows no use. These counts feed `promote` and `shrink`, which keep used grants and remove unused ones, so the mismatch errs toward less access.